**What is Claude for nonprofits, and what would a small charity actually use it for?**

Claude for nonprofits is Anthropic's offering for mission-driven organizations. It connects Claude to the kinds of systems a charity already depends on: donor management platforms, foundation research databases and collaboration tools.

Common uses include program design and evaluation, AI policy templates for your organization, data visualization and reporting, grant planning and donor communications, and research and landscape analysis. A small charity might, for example, use it to plan a grant application and then draft the related messages to donors. Anthropic's use case library has examples to draw on. The offering is available on the Team and Enterprise plans at nonprofit pricing.